**Q: Why can't my script find `trajectory/scores.tsv`? I'm writing a results page for a Claude hillclimb and haven't generated the standard report yet.**

That file is written by the report builder, the script that produces `report.html`, so it is missing until the builder has run. The order for a hand-written hillclimb results page is fixed: run the builder first, then read the per-case scores from `trajectory/scores.tsv`.

There is one fallback. The builder needs `node` or `bun`, and when neither is available to run it, compute the per-case scores from `results.jsonl` in the same way the builder does. With either runtime installed, use the builder's file.